Fewer tokens in the prompt should mean a smaller invoice, reasons the developer of an inventory-reconciliation agent, and he plans to prune the conversation mid-run without testing the effect.

The Claude Platform feature he has in mind is context editing, one of the token-hygiene levers. Token hygiene belongs to the free wins, the levers that lower spend without lowering output quality, but context editing carries a caveat: it does not always save money. In Anthropic's measurements, it cost more than it saved on a short run and changed nothing on a long one.

Those results are internal and directional, so the developer should price the agent's tasks with and without context editing before keeping it. Prompt caching comes first in any case, since it was usually the largest lever Anthropic measured.